The Claude for Excel add-in does not run on Excel 2016 or Excel 2019 with a perpetual or volume license. Excel on Android is unsupported as well. The add-in does run on Excel on the web, on Excel on Windows with a Microsoft 365 subscription at build 16.0.13127.20296 or later, and on Excel on Mac at version 16.46 or later, build 21011600 or later, with macOS 13.3 or later.